An engineering manager is drafting a short guide for six developers whose days mix small routine edits with tangled, loosely defined problems. They want to know what to pick and how often to change it. Lydia Hallie's July 7, 2026 article "Choosing a Claude model and effort level in Claude Code" gives advice for both settings. For the model, it says to choose smaller models for more routine tasks and larger models for more complex or ambiguous ones. For the effort level, which controls how much work Claude does on a request, it says to start with each model's default. Any tuning should be a general preference based on the type of work a person does, rather than a task-by-task decision. The manager's guide can follow that split directly.